**Where the environment key lives in the Modal demo**

The environment key, the credential used to poll a self-hosted environment's work queue, stays in the webhook function in the Modal demo of the `anthropics/claude-quickstarts` repository. It is kept out of the Sandbox because the agent there runs arbitrary bash and can read whatever the Sandbox holds. The Sandbox receives the work item's per-session `secret` and nothing else. The sessions token inside that secret is scoped to one session, so a leaked token cannot claim another session's work.